**Q: Do I use `claude-sonnet-5-6` on Amazon Bedrock as well, or does it have its own naming?**

Bedrock has its own IDs for the latest Claude models:

| Model | Amazon Bedrock ID |
| :-- | :-- |
| Claude Fable 5.2 | `global.anthropic.claude-fable-5-2` |
| Claude Opus 5.6 | `global.anthropic.claude-opus-5-6` |
| Claude Sonnet 5.6 | `global.anthropic.claude-sonnet-5-6` |
| Claude Haiku 5.5 | `anthropic.claude-haiku-5-5` |

Watch the last row: the Claude Haiku 5.5 ID has no `global.` prefix, so building all four from one template would get it wrong. The ID listed for a model is its ID on Bedrock's bedrock-mantle endpoint. Where Bedrock serves a model only on its bedrock-runtime endpoint, the listed value is the inference profile ID instead.